**Q: If I run the morning pulse twice for the same production day in Claude for Manufacturing, I assume I still end up with one record for that day rather than two. Is that right?**

A: Yes. A live dashboard keeps its history in the artifact's own database, with one record per production day for the Operations dashboard and one record per NCR (nonconformance report) for the Quality Register. The plugin's rules make every write a `set` by key, so a second run for the same day overwrites the existing record and never adds another. That keyed overwrite is what keeps the pulse idempotent, meaning a repeat run leaves a single record for the day.